**Sarcasm as a corner case in tweet classification with Claude**

Sarcasm is the challenge in a prompt that asks Claude to classify tweets as "Positive" or "Negative". Take the tweet "Yeah, sure, that was the best movie I've seen since 'Plan 9 from Outer Space'". On the surface it appears positive. It is actually sarcastic and negative, because Plan 9 is famously one of the worst movies ever made. The correct label for this tweet is therefore "Negative".